**Using GitHub's hosted MCP server from Claude Desktop**

To use the copy of github-mcp-server that GitHub runs on its own infrastructure, Claude Desktop on third-party inference needs an endpoint, a transport and a way to supply a personal access token. That token leaves the user's device in request headers and nowhere else. An ordinary remote `managedMcpServers` entry covers all three, and this setup is called the remote connector:

```json
{"name": "GitHub", "url": "https://api.githubcopilot.com/mcp/", "transport": "http", "headersHelper": "/opt/org/bin/github-token"}
```

Confirm the URL, the authentication methods and the scopes your tools require against GitHub's documentation for github-mcp-server, which has the final word on them.